**Review and Stop sharing for former members**

Review is the action in the notice about former members on the Inventory tab of Plugins & skills, or on the Plugins page, in Organization settings of a Claude Team or Enterprise organization. After selecting it, an Owner picks a person from the list of former members. The Owner then selects Stop sharing for one item or stops sharing all of that person's items at once, and confirms. Everyone the item is shared with loses access right away.